In-house counsel Henrik learns during setup that his company's IP management system isn't hooked up, and he doesn't know where to fix that. The cold-start-interview skill in the ip-legal plugin, from Anthropic's claude-for-legal repository, tells Claude to explain how to connect any connector that shows as not connected. Its example phrasing uses Anaqua, the system Henrik's company runs, and gives a route for each product.

In Claude Cowork, the path is Settings → Connectors → Add → Anaqua → sign in. In Claude Code, he adds the Anaqua MCP to his config or does it via `/mcp`. The example also tells him that the plugin works without Anaqua, so he can decide whether to connect it now or carry on with the interview.